The phrase "adds no cost", applied to a latency change on the Claude API, describes the bill and nothing else. It means the change does not raise the dollars spent. It carries no information about whether the model's answers stay the same afterward. That second question is settled by the project's eval, its set of quality tests, and this holds for caching, streaming and limits as much as for any other change. When no eval exists, the change remains a proposal and its timings are labeled "quality not checked".